# Migration guide: from direct tool calls to calls made from code

An application on the Claude API that has Claude query a database once per sales region pays one model round trip per region. Programmatic tool calling moves those calls into a script that Claude writes and runs in a code execution container. Confirm model support first: `claude-opus-5-6` supports the feature, while Claude Haiku 4.5 accepts the tool version but does not.

**Change the tool list.** Add the code execution tool (version `code_execution_20260120` or later) and give your tool an `allowed_callers` value:

```python
tools = [
    {"type": "code_execution_20260120", "name": "code_execution"},
    {
        "name": "query_database",
        "description": "Execute a SQL query against the sales database. Returns a list of rows as JSON objects.",
        "input_schema": {
            "type": "object",
            "properties": {
                "sql": {"type": "string", "description": "SQL query to execute"}
            },
            "required": ["sql"],
        },
        "allowed_callers": ["code_execution_20260120"],
    },
]
```

`allowed_callers` guides Claude to call the tool from code. It is not a security boundary, so keep your handler for direct `tool_use` blocks.

**Change the reply message.** Your client still executes the queries. When a paused response holds several pending programmatic calls, answer them together: one user message with one `tool_result` for each call. Remove any logic that appends a note or other text to that message, because `tool_result` blocks are the only content it may contain.

**What you gain.** A loop inside one script handles all N regions, so the model round trips fall from N to 1. The rows are processed in code before anything returns to Claude, and only the aggregated conclusion enters its context. That saves the tokens the raw result sets would have used.